Most Macs at Rafael's consultancy sign in to Claude Desktop through Company Portal, but a few lack it, and he wants those users to have another way through.

His deployment of Claude Desktop on 3P has `inferenceIdpAuthFlow` set to `broker`, the flow that uses the OS Microsoft Entra broker (Company Portal on macOS, Web Account Manager on Windows). The boolean `browserFallback` in the `inferenceIdpOidc` object (since version 2.7032.0) lets that sign-in continue in the system browser if the broker is missing or reports a fault.

Rafael turns it on, registers the redirect URIs of both the broker and browser flows, and leaves `resource` unset. He notes two consequences. After a fallback, the app stores any refresh token that the identity provider returns. A Conditional Access policy that checks the device can also refuse the browser sign-in, so the fallback may not succeed for everyone.